Some refusals can be answered by another model without a second call from the application, while others remain refusals. The dividing line is the category of the decline: those with a recommended fallback model are re-served by it within the same call, and the rest are left standing. This is the behavior of the `"default"` form of server-side refusal fallback, a beta documented only for the Claude API and Claude Models on Google Cloud (Anthropic managed). In the Anthropic C# SDK, the beta messages call selects it as follows:

```csharp
Betas = ["server-side-fallback-2026-07-01"],
Fallbacks = new Default(),
```